**I've always treated prompt writing as trial and error. Does Anthropic's API course have anything more systematic than tweaking until it looks right?**

Yes. The Claude Academy course "Building with the Claude API" teaches both specific prompting techniques and a way to test them. The prompt engineering techniques include structuring prompts with XML tags, example-based learning and formulating clear directives. On the testing side, you learn to design and run prompt evaluation workflows, which involve generating a test dataset and using automated grading systems. The course's "Prompt engineering techniques" part focuses on prompting strategies, evaluation frameworks and systematic testing approaches. Be aware that the course is listed as retiring soon.